**Filling in the Claude Console wizard for Okta: which value goes where**

Connecting an Okta service app to the Claude API with Workload Identity Federation (WIF) starts on the Workload identity page of the Claude Console: click **Connect workload** and select **Custom OIDC**. The wizard registers an issuer, creates a service account and creates a federation rule. Most values come from Okta.

**Issuer URL.** Enter the URL of a custom authorization server, in the form `https://<your-domain>.okta.com/oauth2/<auth-server-id>`. The `/oauth2/<auth-server-id>` part is required, and the built-in default server uses `/oauth2/default`. The Okta org authorization server cannot serve as the issuer.

**Subject.** Copy the service app's whole Client ID into `subject_prefix`. Leave off any trailing `*`, so that the rule is pinned to that exact app.

**Audience.** Use the audience set on the authorization server, `https://api.anthropic.com`. With this pin, a token that Okta issued for some other audience is rejected.

**Extra conditions.** When finer scoping is needed, first define the claims in the authorization server's **Claims** tab in Okta. The rule's `match` block can then test them through its `claims` map or through a Common Expression Language (CEL) `condition`.

The resulting rule for one app:

```json
{
  "name": "okta-pipeline",
  "issuer_id": "fdis_...",
  "match": {
    "subject_prefix": "0oa1b2c3d4e5f6g7h8i9",
    "audience": "https://api.anthropic.com"
  },
  "target": { "type": "service_account", "service_account_id": "svac_..." },
  "workspace_id": "wrkspc_...",
  "oauth_scope": "workspace:developer",
  "token_lifetime_seconds": 600
}
```

**More than one app.** Three service apps call for three federation rules, each locked as narrowly as its use case allows, rather than one rule stretched over all three.